Dmitri's garden-care app now receives a neat list of requested actions from Claude, yet no watering reminders ever get set. He assumed that describing the list was enough.

In the batch tool pattern, where Claude calls one tool with a list of other tool calls, executing the entries is the developer's responsibility. The Claude Academy course "Claude with Google Cloud's Vertex AI" shows this Python handler:

```python
def run_batch(invocations=[]):
    batch_output = []

    for invocation in invocations:
        name = invocation["name"]
        args = invocation["arguments"]

        tool_output = run_tool(name, args)

        batch_output.append({
            "tool_name": name,
            "output": tool_output
        })

    return batch_output
```

The loop reads `name` and `arguments` from each invocation and passes them to `run_tool`, the app's main routing function that maps a tool name to its implementation. Every result is stored as a dictionary with `tool_name` and `output`. Dmitri then returns the combined list to Claude.